Switching a self-hosted Claude Managed Agents server to another provider, store, or secret manager calls for a cleanup. Any setting that works only with the previous choice keeps the server from starting if it is still set; such settings carry a label like "`bedrock` only". Placement matters as well. A setting whose presence in the settings file stops startup is marked "Environment only", and one that can't be set through any variable is marked "File only".